A plugin version in the Claude Enterprise Plugins API is an immutable snapshot, so its files stay the same forever and one download of its archive is enough. Each further download only counts toward the limit on read requests. To discover versions not yet fetched, watch the plugin's `served_version_id` and `latest_version_id`; when either holds an unfamiliar value, call `GET /v1/organizations/plugins/{plugin_id}/versions` and download the ones that are missing.